A 400 error after switching away from Claude Sonnet 4.6 can come from a request that still sets up manual extended thinking through the following parameter:

```
budget_tokens
```

Anthropic removed that way of configuring thinking in the newer Sonnet model, which refuses such a request with the 400 status. The model that behaves this way is Claude Sonnet 5 (`claude-sonnet-5`).